**`telemetry_destinations.workspaces.list` (Anthropic Python SDK, beta)**

`client.beta.organization.telemetry_destinations.workspaces.list(destination_id, **params)` lists the workspaces of one telemetry destination in an organization. As a beta method in the Anthropic Python SDK, it takes `destination_id` as its first argument and calls GET /v1/organizations/telemetry_destinations/{destination_id}/workspaces. The result is a `SyncPageCursor[BetaTelemetryDestinationWorkspace]`, a page whose items are `BetaTelemetryDestinationWorkspace` objects. The name `client` below refers to the SDK client.

```python
page = client.beta.organization.telemetry_destinations.workspaces.list(destination_id)
# SyncPageCursor[BetaTelemetryDestinationWorkspace]
```